**Q: How do I get a list of the fillable fields in a PDF using the research-agent pdf skill, and what does each entry tell me?**

Use the extraction script from the pdf skill in the research-agent demo of anthropics/claude-agent-sdk-demos, run from the directory that contains the skill's FORMS.md:

```
python scripts/extract_form_field_info.py <input.pdf> <field_info.json>
```

It creates a JSON file with a list of the PDF's fillable fields. The basic entry has four properties. `field_id` is a unique ID for the field, and `page` is the page number, counted from 1. `rect` is the field's bounding box in PDF coordinates. `type` is one of "text", "checkbox", "radio_group" or "choice". Checkbox, radio group and choice entries also describe the values they accept.